**Q: Some of my custom tools return an empty string and others throw. What do I send back to a Claude Managed Agents session with async tools in those cases? I'm on the Python SDK.**

Send a `user.custom_tool_result` event in both cases. It names the call in `custom_tool_use_id` (the ID of the `agent.custom_tool_use` event), holds a text block in `content`, and sets `is_error`. For empty output, substitute the text "(no output)" and keep `is_error` False. For an exception, set `is_error` to True and describe the failure, such as the tool's name plus the error. The agent reads that text. In the code, `run_custom_tool` is your own function and returns text.

```python
try:
    text, is_error = run_custom_tool(call) or "(no output)", False
except Exception as error:
    text, is_error = f"{call.name} failed: {error}", True
client.beta.sessions.events.send(session.id, events=[{
    "type": "user.custom_tool_result",
    "custom_tool_use_id": call.id,
    "content": [{"type": "text", "text": text}],
    "is_error": is_error,
}])
```